A publisher is adding staff sign-in to a manuscript-editing tool that runs on a self-hosted Claude Managed Agents server. The data center allows outbound traffic only to listed hosts, and the network team asks the developer which addresses to open.

The answer starts from `issuer_url`, a required field in each entry of `auth.issuers`, the list of OpenID Connect issuers that the server accepts. Its value must be the issuer's URL exactly as it appears in the `iss` claim of the tokens, so the developer should copy it from a real token.

The server fetches signing keys from two places. One is the host in `issuer_url`. The other is the `jwks_uri` host that the issuer's discovery document names. A network that restricts outbound connections has to admit both. If `issuer_url` were `https://login.example.com` and the discovery document pointed `jwks_uri` at `keys.example.com`, the firewall request would list `login.example.com` and `keys.example.com`.